Seventy-two hours is the GDPR figure Claude is given when reviewing a contract's data breach notification timeline. When the review turns to data moving across borders, the transfer mechanisms to look for are binding corporate rules, adequacy decisions and SCCs (standard contractual clauses). Both points are listed among the key data protection elements in `/review-contract`, the contract review skill of the legal plugin in Anthropic's knowledge-work-plugins repository.